**"Who studied this week?" and Claude Academy enrollments**

A list of last week's most active learners can't be built from the Claude Academy enrollments that the Admin API returns. The records carry no time spent, no lesson progress, no quiz attempts and no scores. One timestamp looks like a substitute but isn't: a member already `in_progress` can go through more lessons while it stays the same, as long as the status holds. That timestamp is `updated_at`.